A 200x200 px thumbnail costs 64 units of input on Claude: 200 divided by 28 is a little over 7, which rounds up to 8, and 8 columns times 8 rows gives 64. The same arithmetic, `⌈width / 28⌉ × ⌈height / 28⌉`, yields 1,521 for 1092x1092 px and 1,296 for 1000x1000 px. Neither the standard nor the high-resolution tier resizes images of these sizes. The unit being counted, a block 28 pixels wide and 28 pixels tall, is called a visual token.